`{ from: creator_subject }` and `{ from: creator_issuer }` are `inference.headers` values for per-person metering at your own model gateway, on a self-hosted Claude Managed Agents server. They carry the session creator's single sign-on subject and the `issuer_url` of that person's identity provider. For the server API key, they read `server` and `cma`. Don't use them to grant access. The server omits both from calls to an inference provider's own hostname. Because a subject can be an email address, have the gateway remove both headers before forwarding a call.